An airport lost-and-found assistant has two items on its to-do list: shrink the demo workspace's allowance, and raise the ceiling for the whole company. The developer hopes one script can do both.

Only the first is scriptable on Claude Platform. A workspace's rate limits can be changed in two places. From code, the Rate Limits API offers the Set Workspace Rate Limits endpoint, which needs Admin API credentials. By hand, the Rate limits page in the Claude Console works too: choose the workspace from the **Workspace** dropdown menu, then click **Edit** next to a model.

Organization-level limits are different. The Rate Limits API can read them but can't update them, so higher ones must be requested. Raising a workspace value doesn't get around this, because the lower of the override and the organization's limit applies.

Setting workspace rate limits is not available on Claude Platform on AWS.